Fallback to standard tier is how Priority Tier on the Claude API handles traffic above an organization's committed capacity. The switch is automatic, so the developer does nothing to trigger it, and the excess requests get standard tier's best-effort availability. Regular rate limits are a separate matter: requests assigned Priority Tier also count against them, and a request that would exceed them is declined. Priority Tier is a legacy service tier that requires an existing commitment, which can no longer be bought.